**Q: At my last job finance was copied on every order. I'd guess StockPilot's notification rules loop Finance in on each purchase order too?**

They don't. The routing table in the notify-templates skill, from the StockPilot workshop in anthropics/cwc-workshops, marks Finance with "Nothing routine." A notification goes to Finance in only two cases: when the balance of open purchase orders (POs) for one supplier would exceed $100k, or when duplicate POs are suspected. The $100k threshold is measured per supplier. Everyday items such as reorder recommendations go to the default `ops` channel, and a single PO over $25k is routed to the purchasing lead by DM or email.